**Q: Our MDM policy allows only Bedrock in Claude Code. If I add Anthropic to `allowedProviders` in server-managed settings, that overrides the machine's list, doesn't it?**

No. An `allowedProviders` list from the machine's own admin sources, meaning MDM policies and managed settings files, stays in force when server-managed settings send a list too. A session can then use only providers that appear on both. With `["bedrock"]` on the machine and `["anthropic", "bedrock"]` from the server, Bedrock alone is permitted. The server-managed list can tighten the machine's allowance but cannot expand it, so add `"anthropic"` on the machine too.

If you rely solely on server-managed settings for the list, it applies only to sessions that fetch those settings. The key requires Claude Code v2.1.285 or later.